**One bad byte sequence is enough to block an edit in Claude Code**

A file can be meant as UTF-8 and still be rejected over one invalid byte sequence, because Claude Code validates the file's bytes in their entirety. The tools involved won't re-encode the file by themselves: their output is UTF-8, or UTF-16LE following its byte-order mark. This applies to the Edit, Write, and NotebookEdit tools, and the resulting message is `File is not valid UTF-8`.